**Two separate agents for one podcast episode**

A podcast studio has one Claude agent that trims audio in a desktop editor and a second that handles shell commands and show-note files. A home-made relay passes messages between them, and the producer now wants episode numbers fetched from the studio's own database as well.

A single agent can hold all of these abilities. On the Claude API, other tools are added to computer use by listing them in the same `tools` array as the computer use entry:

```json
{ "type": "computer_toolset_20260801" }
```

Next to that entry go the bash tool for shell commands, the text editor tool for the show notes, and a custom tool definition for the database lookup. Desktop actions carry `"toolset_name": "computer"`, which the loop should check, since a custom tool can share a name with a member action.